The team behind a community-garden plot manager sent its OAuth app to Anthropic, then realized that the connector wasn't part of the submission. The review is still open.

There may be no need to wait. For sign-up from your connector, part of the signing in with Claude beta, **Submit for review** might be available under **Connectors** on the app's **Settings** tab in the Claude Console. Used from the organization's default workspace, it adds connectors to the same review, replacing the step of including them at publish time.

The remaining steps are unchanged: test each connector first, and show the sign-in button to everyone as soon as the app is **Active**. The team must also read the **Sign-up with Claude** column in each connector's row, because Anthropic can approve the app without approving a connector.